"AI as an Engineering Leadership Multiplier," a webinar on claude.com dated Oct 8, 2026, is described as exploring practical ways to use AI as a leadership multiplier. The description sets a limit on that use: it should happen "without outsourcing judgment, accountability, or the human work of leadership." One listed learning goal is applying AI while keeping the parts of leadership that still need human judgment, accountability, trust, and authentic communication.